On the dashboard of an energy utility's customer chatbot, a report of flagged messages turns green as soon as the team's answer is sent. The developer suspects that "sent" and "received" are different things and wants a trustworthy signal.

The signal is the close reason. In Enterprise Frontier Safeguards (beta), such a report is a Safety Case, and Anthropic closes it when it reads a valid response. A close reason of `responded` confirms that Anthropic has the response. Being closed is weaker evidence, because Anthropic also closes a Safety Case after 7 calendar days with no valid response.

Timing depends on the route. A response through the Safety Cases API (in beta, on select platforms) closes the Safety Case at once. After writing a response file to the bucket, a Safety Case that is still open a day later needs troubleshooting, so the dashboard should raise it then.